cosign is the tool used to verify the Claude Enterprise MCP tunnel stack before an install or upgrade. It needs outbound access on 443 TCP to two hosts, `us-docker.pkg.dev` and `tuf-repo-cdn.sigstore.dev`. Both connections are used during the verification step, ahead of the install or upgrade itself. Include the pair in the egress rules for wherever you run cosign, since allowing only one of them leaves the requirement unmet.